**Decision guide: which vault call and which ID? (Managed Agents, Java SDK)**

A vault in Claude Managed Agents stores credentials for MCP servers. The Anthropic Java SDK exposes vault operations in its beta namespace at `client.beta().vaults()`, and they differ in which identifier they take. Pick the call by what you want to accomplish.

**You need somewhere to keep credentials.** Create a vault. No ID goes in, and one prefixed with `vlt_` (such as `vlt_01ABC...`) comes out. The params class is `com.anthropic.models.beta.vaults.VaultCreateParams`.

```java
var vault = client.beta().vaults().create(
    VaultCreateParams.builder().displayName("Alice").build());
```

**You have a vault and a new credential.** Add it through `credentials().create`. The vault ID leads the argument list, and the authentication details go in `.auth(...)`; here `newAuth` stands for a built `BetaManagedAgentsMcpOAuthCreateParams`.

```java
var credential = client.beta().vaults().credentials().create(vault.id(),
    CredentialCreateParams.builder()
        .displayName("Alice's Slack")
        .auth(newAuth)
        .build());
```

**A stored credential has new tokens, for example after a token refresh.** Rotate it with `credentials().update`. The credential's own ID is now the positional argument, and the vault ID moves into the builder. `rotatedAuth` stands for a built `BetaManagedAgentsMcpOAuthUpdateParams`.

```java
client.beta().vaults().credentials().update(credential.id(),
    CredentialUpdateParams.builder()
        .vaultId(vault.id())
        .auth(rotatedAuth)
        .build());
```

**You want to archive the vault.** The call sits directly on `vaults()` and is given the vault's ID:

```java
client.beta().vaults().archive(vault.id());
```

Of the three calls that act on something existing, only credential update puts a credential ID in the positional slot.